After machine-caused failures, intended differences and untested P0 business rules have been given their own next steps, a verification run may still show a failing test or a difference between legacy and modernized behavior. Anything left over points to `/code-modernization:modernize-transform $system <module>`, with the system's name and the module filled in. If the work is a same-stack uplift, the user runs `/code-modernization:modernize-uplift $system` instead. Claude names these commands at the end of `modernize-verify`, the check in the Code Modernization plugin for Claude Code that issues one verdict per module.